**I thought a Claude federation rule was just the matching conditions. A teammate's version has extra fields. What else belongs in one for Kubernetes?**

The `match` block is only part of it. In Claude API Workload Identity Federation, a rule also names its issuer, target, workspace, scope and token lifetime:

```json
{
  "name": "onprem-inference",
  "issuer_id": "fdis_...",
  "match": {
    "subject_prefix": "system:serviceaccount:inference:inference-worker",
    "audience": "https://api.anthropic.com"
  },
  "target": {
    "type": "service_account",
    "service_account_id": "svac_..."
  },
  "workspace_id": "wrkspc_...",
  "oauth_scope": "workspace:developer",
  "token_lifetime_seconds": 3600
}
```

`issuer_id` takes the `fdis_...` ID of the federation issuer registered for your cluster, and `target` maps matching tokens to an Anthropic service account by its `svac_...` ID. This example uses a `wrkspc_...` workspace, the `workspace:developer` OAuth scope and a lifetime of 3600 seconds.